**A message to our claude.ai Owner about the MCP tunnel's certificate authority**

Hello Dana,

Our Claude Enterprise MCP tunnel, deployed with Helm, may have lost its certificate authority (CA). Parts of the repair happen on the tunnel's page, which an Owner or Primary Owner opens from **Organization settings > Tunnels** in claude.ai, so I need your help four times.

1. **Look under Certificates.** Tell me whether setup added a new CA. This install worked previously, so a new entry from setup would confirm that our stored CA was lost and that we should switch to the added one.

2. **Compare a fingerprint.** After the cluster serves the new certificate, I'll print the install's CA fingerprint and send it. Check it against the CA that setup added. If they differ, please revoke nothing. I would then replace the CA that setup created instead of continuing.

3. **Revoke the old CA.** This waits until I report a passing tool call test through the tunnel. We'll follow the procedure "Revoke an unused certificate": I list the CAs that our installs use, including stopped installs, and you compare that list with the unrevoked CAs under **Certificates**. The old CA is the one absent from my list. Requests fail immediately on any install that still uses a revoked CA, until an Owner adds it again or we replace it.

4. **Revoke setup tokens.** Under **Setup tokens**, revoke each one we obtained for this install that isn't revoked yet. Because we run Helm, I'll delete any `tunnel-setup` Secret on my side.

Thank you,
Marc